A vault in Claude Managed Agents (beta) keeps its stored credentials out of the sandbox on the outbound path, but it does not filter what comes back. Responses reach the sandbox unredacted. If a service returns the credential, as an endpoint that echoes request headers would, code in the sandbox can read the real value in that response. For that reason, allow only hosts you trust to receive requests carrying a vaulted credential.